**Q: My Claude computer use agent failed halfway through a task. How can I see what it was looking at and why it did what it did?**

Use the trajectory viewer, one of the debugging utilities in Anthropic's computer use reference implementation. Start it with:

```
streamlit run viewer/app.py
```

It loads a recorded trajectory, meaning the record of an agent's run, and lets you step through the turns one at a time. For each step you see the screenshots, the thinking, the tool calls and the usage. Anthropic describes it as best for answering "what did the model actually see, and what did it decide?" after a failed run. The viewer is an optional debugging aid and isn't needed for a working integration.